Three new values arrive at a marina's berth-reservation assistant after Slack renews a dockmaster's login: an access token, an expiry date and a refresh token. The Go service already has the old ones stored for its agent and needs to overwrite them.

In Claude Managed Agents, that stored login is a credential inside a vault, and rotating it is a call to `client.Beta.Vaults.Credentials.Update`. The `Auth` field uses the `OfMCPOAuth` variant of the update union. Both tokens are wrapped in `anthropic.String` here, and the refresh token sits inside `Refresh`.

```go
_, err = client.Beta.Vaults.Credentials.Update(ctx, credential.ID, anthropic.BetaVaultCredentialUpdateParams{
    VaultID: vault.ID,
    Auth: anthropic.BetaVaultCredentialUpdateParamsAuthUnion{
        OfMCPOAuth: &anthropic.BetaManagedAgentsMCPOAuthUpdateParams{
            AccessToken: anthropic.String("xoxp-new-..."),
            ExpiresAt:   anthropic.Time(time.Date(2026, time.May, 15, 0, 0, 0, 0, time.UTC)),
            Refresh: anthropic.BetaManagedAgentsMCPOAuthRefreshUpdateParams{
                RefreshToken: anthropic.String("xoxe-1-new-..."),
            },
        },
    },
})
```

The Go SDK takes the credential's ID as the argument and the vault's ID in `VaultID`.